Hiroshi is an independent consultant who helps clients run Apache Kafka and WarpStream. He keeps explaining the same procedures and would like to turn that knowledge into something reusable that his clients can add to Claude.

A skill that makes other skills fits this goal. The Streaming Skills Plugin, listed in the Claude plugin marketplace, includes `confluent-skill-creator`, whose description begins, "Create Confluent-specific skills for external users." The listing says to use it when users want to create, build or author a new skill related to technologies that include Confluent Cloud, Confluent Platform, Apache Kafka and WarpStream.

Both of Hiroshi's subjects appear among those named technologies, and his aim is to author something new, so his case matches the stated conditions. He can get the plugin through the "Add to Claude" link on its marketplace page.